**Q: My feature is a command-line flag, so there's no UI. How do I show it in html-plan?**

In html-plan, a behaviour whose output is text (a CLI, a log, a generated file) is shown as a `doc-mock` with `frame="terminal"`, or as a `doc-code` of the output.

```html
<doc-mock frame="terminal" title="postbox" w="470"><template><span class="dim">></span> postbox send --at "mon 8:00"
<span class="g">✓</span> Scheduled for <b>Mon 8:00</b></template></doc-mock>
```

The terminal frame is a dark mono surface. It comes with the helpers `<b>` and `.dim .g .r .y .b .m .o .inv .box`, and the example above uses `.dim`, `.g` and `<b>`. Keep the width attribute `w` at 480 or less, which is about 55 columns.